**A block opened and closed with zero deltas in my Claude stream. Did I lose events?**

If the block's type is `fallback`, nothing is missing. That block marks a handover by server-side fallback, the beta feature (header `server-side-fallback-2026-07-01`) that retries a refused request on another model inside the same API call, and it carries no deltas.

A handover partway through a stream runs in this order, for example:

1. `content_block_stop` closes the open block at index 0.
2. `content_block_start` opens the `fallback` block at index 1.
3. `content_block_stop` closes index 1, with no `content_block_delta` in between.
4. `content_block_start` opens a new `text` block at index 2, with `"text":""`.

Read the handover details from the `content_block_start` event in step 2, where `to.model` names the model that takes over.